Noor, a data analyst with years of shell habits, is composing a long prompt in Claude Code. She deletes a clause, realizes it belonged at the end of the sentence, and retypes it from memory. In her shell she would simply have pasted the deleted text back with a keystroke.

Claude Code gained that keystroke in version 2.0.49, released November 21, 2025, which added readline-style ctrl-y for pasting deleted text. "Readline-style" means the shortcut follows the convention of readline line editing. Instead of retyping, Noor presses ctrl-y to paste what she deleted.

If ctrl-y does not paste anything for her, the first thing to rule out is an install older than 2.0.49. She can check with:

```
claude --version
```